The default provider block is all the team workspace and CI identity example for the Anthropic Terraform provider uses. Its workspace, service account, membership, issuer, and rule are Claude API organization resources, so sign in with `ant auth login --profile admin --scope org:admin` before applying. The team's workflow can't manage them: its rule's scope, `workspace:developer`, covers resources inside the workspace only. A second, aliased provider block is needed only when the same configuration also manages Managed Agents resources in an existing workspace.